**When the model sees a link instead of the image**

An agent on a self-hosted Claude Managed Agents server may get nothing but a web address where you expected it to see a picture or a document. That happens when the user message refers to the content by URL and the server either goes through a model gateway or doesn't call the Claude API. Replace the `url` source with a `base64` one; for documents, a `text` source is a second choice.